`metrics` in `_state.json` can be left out when the built-in adapter of Claude Platform's hillclimb eval report tooling is used. Metrics are the things that each example is graded on. When `_state.json` does not list them, the adapter infers them by taking the union of the `grade` keys. The on-disk `_state.json` is an input to the adapter and differs from `state.json`, the adapter's output, where `metrics` is a required field.